A hobbyist writing a command-line trivia game in Python wants the simplest thing possible: send one line to Claude, wait, and print the words that come back. Nothing else in the script needs to run meanwhile.

The synchronous `Anthropic` client in the Anthropic Python SDK fits. Its `client.messages.create` method takes `max_tokens`, a `messages` list and a `model`:

```python
from anthropic import Anthropic

client = Anthropic()

message = client.messages.create(
    max_tokens=1024,
    messages=[{"role": "user", "content": "Ask me a trivia question"}],
    model="claude-opus-5-6",
)

for block in message.content:
    if block.type == "text":
        print(block.text)
```

The reply lives in `message.content` as content blocks, each carrying a `type`. To get the words, the game loops over the blocks, keeps those whose `type` is `"text"`, and prints each one's `text`.